**Q: Having built a few agents, I'm wary of extra subagents. What does StockPilot's forecasting skill actually gain from one?**

The gain it claims is context isolation. The `forecasting` skill in Anthropic's StockPilot workshop argues that spotting seasonality and promo effects requires the full 90-day sales history in context, which is about 90 rows multiplied by however many SKUs are involved. Loaded into the main agent's context, that data crowds out the rest of the task. A subagent gets its own context window, does the analysis there, and hands back a small JSON result. The skill shares some of your wariness, since it also says that using a subagent when one isn't needed wastes turns.